**Troubleshooting: unexpected EFS values on a customer's user profile**

This entry is for platforms that offer Enterprise Frontier Safeguards (EFS) to their customers and read each customer's EFS status from the customer's user profile.

**Symptom: `programs.efs` is empty.**
The empty value looks different in each SDK language. It is `null` in general, `None` in Python and Rust, `nil` in Ruby, and `Optional.empty()` in Java. In C# and Go the field itself is named `Programs.Efs`. Start by checking whether your team removed the customer's eligibility mark. If it did, the empty value is the expected result. If the mark wasn't removed by you, this is the troubleshooting case called "A customer has no status", and it needs follow-up.

**Symptom: a feature you rely on reads `inactive`.**
The same first check applies. If you didn't remove the eligibility mark, bring the question to your Anthropic account team. For a customer on zero data retention (ZDR) instead of EFS, use the rules for stopping ZDR here, and also when the status is `rejected`.

**Symptom: the profile lookup returns 404 after a webhook event.**
On Claude Platform, a handler for `user_profile.program_status_updated` retrieves the profile named in `data.user_profile_id`. A 404 on that request tells you the profile was deleted.

**Symptom: the profile looks newer than the event.**
This is possible, because the `programs.efs` value you retrieve can be more recent than the event. Act on the value from the profile.